**I'm an Admin in our Claude Enterprise org and I belong to the group that we assigned to the role with our Anthropic grant. Being in the group should be enough to get access, right?**

Not if you kept your built-in role. In Claude Enterprise, a grant (a program that Anthropic issues to an approved organization) applies to members through custom roles. Anyone who should get access needs the role type "Custom" on the Members page. Owners and Admins who keep their built-in role are not covered by custom roles, so the role that carries the grant doesn't apply to them.

Open the Members page and check the role type of each person who is supposed to use the grant, including yourself.